`~/.claude.json` and `<project>/.mcp.json` are the correct files for Model Context Protocol (MCP) server configuration in Claude Code. Running `claude mcp add --scope user` writes user-scoped servers to the `mcpServers` key in `~/.claude.json`. Project-scoped servers go in `.mcp.json` at the project root. Claude Code doesn't read `~/.claude/.mcp.json`, `~/.claude/config/mcp.json`, `~/.claude/mcp.json`, or `%APPDATA%\Claude\mcp.json`, so a server written to one of those paths won't appear in `/mcp`.